**Connect once, then save in every workspace**

Setting up a fresh Amazon S3 bucket is only half of the work of getting your Claude workspaces to write to it. After the bucket exists and is connected, every workspace still pointed at the previous bucket needs the new one selected and the selection saved. Those two actions together make up a bucket change in Enterprise Frontier Safeguards (EFS), which is in beta. If your organization runs on Claude Platform on AWS, put a question to your Anthropic account team first, before either action.